A backend developer runs an internal reporting tool on the Claude API. Every request relies on the same packaged instructions and scripts, each one starts from scratch, and colleagues complain that the answers are slow to arrive.

The package is a custom skill, which extends Claude with an organization's own workflow. For response speed, the Claude Cookbook names caching as the strategy and implements it one way: reuse skill containers. The developer should therefore keep using an existing skill container for repeated work instead of starting with a fresh one each time.

Other optimizations for custom skills address different symptoms. Minimal frontmatter in SKILL.md speeds up skill discovery, lazy loading of files reduces token usage, and combining skills avoids duplication. Faster responses are the specific benefit of container reuse.